**How to score fraud indicators on a desk_agent claim file**

These steps follow step 9.9 of the fictional Acme Insurance manual, which the desk assistant in the desk_agent eval of anthropics/claude-cookbooks receives in its system prompt. The points come from the manual's section 5.1 table, and an indicator counts only when the claim file supports it.

1. **Fix the windows.** Count days as calendar days between two dates, so that June 1 to July 1 is 30 days. For a window of N months ending on the date of loss, begin on the same calendar day N months earlier and end the day before the loss. For an illustrative loss on June 15, a 12-month window runs from June 15 of the previous year to June 14.
2. **Search the ledger by policyholder.** For prior claim frequency, keep this policyholder's rows with status "paid" and a loss date in the 36 months ending on this date of loss. Drop the current claim and any claim closed without payment.
3. **Search the ledger by shop.** For the repair shop indicator, keep rows for any policyholder at the shop on this estimate with SIU flag Y and a loss date in the 12-month window. Match the full shop name, because shops with similar names are different businesses.
4. **Check the notes and removed lines.** Score "Damage inconsistent with described facts" if the appraiser says so in the file notes, or if the area check in 9.4 item 1 removed two or more estimate lines. The manual says: "Do not score it on your own view of the estimate."
5. **Check the loss type.** Use the police report indicator for theft, vandalism and hit-and-run losses only.
6. **Read the financial distress row literally.** Score only what the 5.1 row names; a lapse for non-payment does not qualify.